**One key for both calling Claude and managing the org?**

*My app has a workspace-scoped API key for the Messages API. Can I reuse it to list members? Or go the other way and use an admin key for everything?*

Neither swap works. Workspace-scoped API keys don't work on Anthropic's Admin API endpoints (`/v1/organizations/*`), with the single exception of `GET /v1/organizations/me`. In the opposite direction, an Admin API key (`sk-ant-admin...`) doesn't work on the Messages API, and neither does an OAuth token whose only scope is `org:admin`.

With these credentials, your app keeps its workspace-scoped key for sending messages and uses a credential that the Admin API accepts, such as an Admin API key, for listing members.